The volunteers behind a pub-trivia question generator want a checklist for nights when its Claude API login is refused and someone has to work from the identity token itself.

The generator uses Claude Platform's Workload Identity Federation, exchanging a provider-signed JWT for a short-lived Anthropic token. The Claude Console's authentication history comes first, because it usually names the failed step. If manual debugging is still needed, run six checks in this order:

1. Decode the JWT that was sent.
2. Check that `iss` equals the registered `issuer_url` byte for byte.
3. Check that `aud` contains the federation rule's `audience` exactly.
4. Compare `sub` with `subject_prefix`, and each entry of the rule's `claims` map with the same-named top-level claim.
5. Check `exp`, `nbf` and `iat`, allowing a 30-second skew window.
6. Check that the issuer's public key set (JWKS) is reachable, or still current in `inline` mode.